# Worked example: tagging a project on the day it's created

Priya creates a project and wants its usage reported under her team's name. She uses the Claude Admin API for project tags, which is in beta, and meets four surprises.

**A `404` for a project that exists.** Her first request goes out seconds after creation and fails. A project created moments ago can return `404` briefly, and the SDK leaves that error unretried, so she sends the request again herself. For an older project, she would not retry; she would check the ID, because the API couldn't find it.

**`unknown_tag_key`.** The second attempt returns `400` with this code in `error.details.error_code`. She had put `teams` in `tags`. Tag keys are defined in claude.ai's settings, and when she lists them, she finds that `key` is `team`. She matches it exactly.

**`tag_key_not_list`.** Assuming that values must be registered, she tries to add `search` to the values of `team` and gets another `400`. This key takes any value, so its values can't be listed or added to. She sets `search` on the project without adding it, and the request succeeds.

**An empty value in the report.** She opens a report right away and sees no value. The tag changed recently, so the right move is to check again later. If the gap remained, she would consider three other causes: the usage came before the tag was set, the usage has no project, or the project was upgraded.